`jsonSchemaOutputFormat()`, the Claude TypeScript SDK helper that supplies a plain JSON schema for structured outputs, takes the schema first and an optional second argument after it. Called with the schema alone, it transforms that schema in the same way as `zodOutputFormat()`, the SDK's helper for Zod. Called with `{ transform: false }` in the second position, it sends the schema with no changes.

```typescript
// Default: the schema is transformed
jsonSchemaOutputFormat(schema);

// The schema is sent unchanged
jsonSchemaOutputFormat(schema, { transform: false });
```